**Q: Checking my understanding of the Zoom Video SDK for Web: when the command channel's status changes, my handler gets a `ConnectionState` directly, not an object of message fields. Correct?**

Correct. The event is `command-channel-status`, and it fires whenever the status of the command channel changes. The payload handed to your handler is a `ConnectionState` value. The events reference in the partner-built Zoom plugin for Claude gives the signature as follows:

```typescript
client.on('command-channel-status', (payload: ConnectionState) => {});
```

Messages arriving on the command channel are reported by a separate event, `command-channel-message`, which is the one whose payload carries fields such as the text and the sender.